A solutions architect has been asked to explain how the pieces of a demo project tracker fit together on AWS. The tracker is Canopy, specified in `prompts/canopy/BUILD_PLAN.md` in Anthropic's archived re:Invent 2025 repository anthropics/riv2025-long-horizon-coding-agent-demo.

The plan calls for a full-stack serverless application structured as a monorepo, meaning that all parts live in one repository. There are five parts:

- Shared: Zod schemas that define the API contract and serve as the source of truth for types
- Frontend: a React single-page application (SPA) deployed to S3 + CloudFront
- Backend: Lambda handlers behind API Gateway (HTTP API)
- Database: DynamoDB with single-table design
- Infrastructure: an AWS CDK stack defining all resources

The frontend reaches the API through the `VITE_API_URL` environment variable, and both frontend and backend import their types from the `shared/` package.